**First week with Claude Platform, and I've been asked to script a machine identity for our inference worker. Could someone show the Python call and what comes back?**

That machine identity is a Workload Identity Federation (WIF) service account, created through the Admin API. Have an OAuth token with the `org:admin` scope in `ANTHROPIC_AUTH_TOKEN`, make sure `ANTHROPIC_API_KEY` is unset, and run:

```python
client = anthropic.Anthropic()

service_account = client.organization.service_accounts.create(
    name="inference-worker", organization_role="developer"
)

print(f"id: {service_account.id}")
```

The endpoint replies with the account it just made. Among its fields are `id` (starting with `svac_`), `name` (`"inference-worker"` here), `organization_role` (`"developer"`), `created_at`, and `type`, whose value is `"service_account"`. Keep the `id`: a federation rule refers to it as its target `service_account_id`.